**Q: I tried to run Claude Science without the sandbox on our lab server, and it quit with "Your admin doesn't allow…". Did I mistype something? Here's what I ran:**

```bash
~/.local/bin/claude remote-control --only-plugins claude-science --dangerously-skip-sandbox
```

Your command is the right one. A message beginning "Your admin doesn't allow" is how it stops when an Owner of your Team or Enterprise organization has added `"remoteTools": { "allowWithoutSandbox": false }` in **Organization settings > Claude Code > Managed settings**. That block prevents members who connect with remote control from turning off the sandbox, which limits the files and sites code can reach, and from allowing Slurm jobs outside it. Keep the sandbox on or ask an Owner. Without the sandbox, code can do anything you can on that machine, including deleting files.